The Eno.vn plugin for Claude Code reaches the eno.vn marketplace in Vietnam through eno.vn's hosted MCP server. Authentication is done by signing in with the user's own eno.vn account. The listing states it directly: "You sign in with your eno.vn account; no API key."